**Blocking non-web URLs in my browser executor. Must the refusal be wrapped in an array of text blocks?**

A plain string works. When your application runs the browser use tool (`browser_toolset_20260801`) for the Claude API and declines a `navigate` call because of the URL's scheme, answer it as an ordinary error result:

```json
{
  "type": "tool_result",
  "tool_use_id": "toolu_01LeUTyqkhRxBFq1QTG3pkwN",
  "toolset_name": "browser",
  "is_error": true,
  "content": "Error: Navigation refused. Only http and https URLs are allowed."
}
```

The message states both the refusal and what is permitted, which gives Claude something to act on. Keep `"toolset_name": "browser"` on the result, use the `tool_use_id` of the call you refused, and leave off any `browser_state` block (the tab report), since error results can't carry one.